**Which resource URL Claude Desktop sends, and whether Entra can register it**

At sign-in to a managed MCP server, Claude Desktop takes the `resource` field from the server's protected-resource metadata and sends it to the identity provider. A value that is just an origin gets a slash added at the end. That detail decides whether an administrator facing Microsoft Entra error `AADSTS9010010` can register the URL, since Entra ID refuses URIs that end in a slash. Where the URL has no final slash, adding it to the API's Application ID URIs is an alternative to turning on **Omit resource parameter**.